An insurance-claims startup builds on Claude Platform, and a large carrier wants to hold its own storage bucket and encryption key. The engineer has an Amazon S3 bucket and a key on the checklist and wonders what is missing.

Setting up a customer's own bucket and key for Enterprise Frontier Safeguards (EFS) covers three things: bucket, key, and linked workspace, meaning a workspace tied to one customer's user profile.

If the carrier already has a linked workspace, turn on EFS there with the Admin API: one request attaches the bucket, turns off Anthropic Human Review, and sets `transcripts_storage` to the same bucket as `safeguards_storage`. Attach the key then or later, and send no request through the workspace, even a test, until it is attached. A workspace on Legacy zero data retention can't turn on EFS; create a new linked workspace and move the traffic.